**`ANTHROPIC_BASE_URL` gateways and Claude Code's advisor**

`ANTHROPIC_BASE_URL` is the variable used to configure an LLM gateway for Claude Code. When a session runs through such a gateway, the advisor tool is not guaranteed to work: its availability depends on whether the gateway forwards the request intact to the Anthropic API. The advisor is a deprecated feature that lets Claude consult a second, typically stronger model, and it runs server-side on Anthropic's infrastructure as a server tool.